**Full example of a federation rule for Entra on AKS?**

*Need the complete JSON for an AKS worker calling the Claude API via Entra Workload Identity, v2.0 tokens.*

This rule maps matching Entra tokens to an Anthropic service account:

```json
{
  "name": "azure-inference-worker",
  "issuer_id": "fdis_...",
  "match": {
    "audience": "<APP_ID>",
    "claims": {
      "oid": "9f8e7d6c-1a2b-3c4d-5e6f-...",
      "tid": "<TENANT_ID>"
    }
  },
  "target": {
    "type": "service_account",
    "service_account_id": "svac_..."
  },
  "workspace_id": "wrkspc_...",
  "oauth_scope": "workspace:developer",
  "token_lifetime_seconds": 600
}
```

Here `issuer_id` identifies your tenant's federation issuer, `<APP_ID>` is the client ID of the audience app registration, `oid` is the managed identity's object ID, and `tid` is the Entra tenant ID. The `600` is the lifetime in seconds of the Anthropic access token that the exchange returns. Enter the values in the Claude Console's **Connect workload** wizard or send them to the Admin API.